# How to add a translator sub-agent in the Claude Agent SDK workshop (Python)

Anthropic's Agent SDK workshop repository, `anthropics/agent-sdk-workshop`, ships a shared library of six sub-agents. A sub-agent is a specialist to which the main agent delegates work. When none of the six does the job you need, you can write your own. These steps add a translator.

**1. Open the library.** It lives in `02-breakouts/_shared/subagent_library.py`. Everything in the library is held in one dict, `SUBAGENT_CATALOG`, whose keys are sub-agent names and whose values are `AgentDefinition` objects.

**2. Add an entry.** Fill in four fields: `description`, `prompt`, `tools` and `model`.

```python
SUBAGENT_CATALOG: dict[str, AgentDefinition] = {
    ...
    "translator": AgentDefinition(
        description=(
            "Translates text between languages. Use when you need to "
            "present content in a different language than the source."
        ),
        prompt=(
            "You are a professional translator. You will receive text "
            "and a target language. Produce an accurate, natural-sounding "
            "translation. Preserve tone and register. If a term doesn't "
            "translate cleanly, use the closest equivalent and note it "
            "in brackets."
        ),
        tools=[],  # translator works from the prompt, no tools needed
        model="haiku",
    ),
}
```

The tool list is empty because translation needs only the text and the target language, so this sub-agent can work from its prompt alone.

**3. Enable it in a breakout.** Open the `config.py` of any breakout in the workshop and put the catalog key in the `SUBAGENTS` list:

```python
SUBAGENTS = ["researcher", "translator"]
```

**4. Re-run the breakout.** The main agent delegates by calling the `Task` tool, and "translator" is now among the options it has when it makes that call.